Every Monday, a sales coordinator named Elena opens HubSpot, copies deal figures from the screen and pastes them into a chat with Claude. When the list is long, she downloads a file and uploads it instead. Both habits take time, and she would like Claude to read the numbers on its own.

The HubSpot connector in Claude.ai removes that step. A connector links Claude to an outside tool so that it can pull current data directly. Elena opens Settings > Capabilities, finds the HubSpot connector and enables it.

Once HubSpot is connected, Claude can read sales data and pull metrics on demand. Elena no longer exports files or copies anything by hand. She can write "Pull October through December from HubSpot and show the top 3 reps by revenue," and Claude fetches the figures from the CRM.